A query template written for a Claude Console organization may return nothing when reused in a Claude Enterprise (claude.ai) organization. The beta Usage and Cost Analytics API shares all of its filters between the `/usage` and `/cost` endpoints, so switching endpoints isn't the problem. The organization type is. On Enterprise, three filters select no rows and give no error: `api_key_id`, `workspace_id` and `service_tier`. Remove them before trusting an empty result.